**"Memory note written" (Research Desk rubric, criterion 4)**

"Memory note written" is the fourth criterion in the filing-analysis rubric of the Research Desk, workshop sample code in Anthropic's GitHub repository anthropics/cwc-workshops. The desk memory is a shared memory store into which each filing analyst agent writes what it learned. To meet the criterion, a note must exist in that memory at the path given in `memory_note_path`. The note must cover the same filing that the analyst examined, and the template's sections must be present in it.